# Code review: a health check for a Claude API telemetry destination

A telemetry destination is the OpenTelemetry endpoint that receives an organization's spans from the Claude API. This Python check takes a `TelemetryDestination` object parsed from JSON:

```python
def is_failing(dest):
    return dest["delivery_health"]["traces"]["last_error"] is not None

def last_activity(dest):
    return dest["updated_at"]
```

**`is_failing` never recovers.** `delivery_health.traces` holds the latest span delivery results. `last_error` and `last_error_at` stay null until a delivery first fails, always change together, and aren't cleared by a later success. `last_success_at` is null until the first successful delivery. Compare the two times, because a `last_success_at` later than `last_error_at` shows that a delivery succeeded after the failure:

```python
from datetime import datetime

def parse(ts):
    return datetime.fromisoformat(ts.replace("Z", "+00:00"))

def is_failing(dest):
    health = dest["delivery_health"]["traces"]
    if health["last_error_at"] is None:
        return False
    if health["last_success_at"] is None:
        return True
    return not parse(health["last_success_at"]) > parse(health["last_error_at"])
```

**`last_activity` reads the wrong field.** `updated_at` marks the last change to configuration or state, and changes to `delivery_health` leave it alone. It is also not a complete record of edits: adding or removing a single workspace on the list doesn't move it, while an update that changes the list does. An update that sets a header value always moves it, even when the value is unchanged.

**Alert text.** The alert can quote `last_error`, but the message is brief. Examples are `timeout`, `TLS failure`, `connection failure`, `temporary DNS failure`, `HTTP error (status 503)`, `redirect (status 301)` and `invalid address`, the last of which covers both a nonexistent hostname and an address that isn't publicly routable. No response body, header value, network address or TLS detail ever appears in it.